**Four use cases compared: what Anthropic says Claude can do in Microsoft Foundry**

Anthropic's Claude in Microsoft Foundry page presents four use cases for Claude: coding, customer support, productivity and financial analysis. Every capability below is Anthropic's claim, made about Claude without naming a specific model version.

| Use case | Tasks that Anthropic lists | Quality or scope claimed |
|---|---|---|
| Coding | Complex engineering tasks | Problems that would typically take a full day of engineering work |
| Customer support | Ticket triage, on-demand complex inquiries, multi-step support workflows | Conversational responses and a warm tone |
| Productivity | Extracting information, categorizing and summarizing, handling large amounts of text | High speed and accuracy |
| Financial analysis | Financial analysis and predictive modeling | A range from entry-level analysis to advanced modeling |

The four descriptions emphasize different things. Coding is described in terms of difficulty and time saved, and Anthropic also states there that its models are at the forefront of coding, math and reasoning skills. Customer support is the only entry that mentions manner, and it credits rich context awareness for the handling of complex inquiries.

Productivity and financial analysis are defined partly by the material that Claude works on. For productivity, Anthropic names business emails and documents as places from which Claude can extract relevant information, and survey responses as text that Claude can categorize and summarize. For financial analysis, the named inputs are regulatory filings, market reports and internal data, and the claim is that Claude can connect insights across them.